Working with raw JSON rather than an SDK, the author of a beekeeping advice app needs the request body that condenses a chat's opening while sparing its latest exchange.

On the Claude API this is a keep-tail compaction request (beta): a Messages API call holding only the older messages plus a `compaction` field. With two turns in the history and the second one kept, the body carries just the first:

```json
{
  "model": "claude-opus-5-6",
  "max_tokens": 16000,
  "messages": [
    {
      "role": "user",
      "content": "I have two hives. Help me plan a spring inspection."
    },
    {
      "role": "assistant",
      "content": "Check food stores, look for eggs, and note the colony size."
    }
  ],
  "compaction": { "type": "summarize" }
}
```

The kept turn stays out because the API summarizes everything it receives. This request needs the `compact-2026-09-04` beta header. The follow-up request, which sends the returned block ahead of the kept turn, needs that same header.